Accuracy versus latency and cost is the trade-off when picking a Voyage AI by MongoDB reranker, a third-party model that orders documents by relevance to a query and can sit in a Claude retrieval pipeline. Where response time and expense come first, the fit is `rerank-3-lite`, which succeeds `rerank-2.5-lite`. Most applications are pointed to the option with the highest accuracy, the successor to `rerank-2.5`, named `rerank-3`.